Mei-Lin maintains translations for an old desktop application, and some of its string files were saved years ago by a legacy tool. When she asks Claude Code to correct a typo in one of them, the edit is refused with `File is UTF-16 big-endian (it starts FE FF), which these tools cannot write`. A second file produces `File has NUL bytes in its first 8 KB`.

Her first idea is to convert everything to another encoding by hand, though the application expects the files as they are. Claude Code offers a simpler route for both messages: ask Claude to make the change with a shell command that keeps the file's encoding.

She types, "Fix the typo using a shell command, and preserve the file's current encoding." That instruction moves the edit to the shell, and the part about encoding tells Claude to leave the file's format intact.